An hour before a demo, a game developer asks for a review of her new inventory system. She has time to fix only the most serious problems and needs the feedback sorted so that she can tell which ones those are.

The CodeRabbit plugin for Claude Code organizes its reviews by severity level, in three groups:

- **Critical findings** cover security issues and bugs.
- **Suggestions** cover code improvements.
- **Positive feedback** covers code strengths.

Since bugs and security issues are gathered under Critical findings, she can read that group first and leave the Suggestions until after the demo. The Positive feedback group tells her what is already strong in her code. She gets the review by running `/coderabbit:review` in Claude Code, having already installed and authenticated the CodeRabbit CLI that the plugin needs.